Long system prompts can stay in Claude's prompt cache through several rounds of threshold compaction (the Messages API's automatic summarization at a token trigger, beta header `compact-2026-01-12`). The goal is that each compaction writes only the new summary to the cache and reads the system prompt from its existing entry. That outcome depends on caching the system prompt separately from the conversation, which is done by ending the system prompt with its own `cache_control` breakpoint.